"There's no status here," a support contractor for a home-inspection report writer tells the lead developer. A surveying firm says it connected its Claude organization yesterday, and the contractor sees nothing on the firm's row in the Claude Console to confirm it.

The cause can be the contractor's role. Under Linked billing (Claude Platform OAuth, beta), a customer's approval connects their Claude organization to a user profile, the entry that represents the customer on the app company's side. That company's User profiles page displays a connected customer's profile as **Linked**, but only members with the Admin role see this status. For anyone else, a missing label says nothing about the connection. The lead developer, who is an Admin, opens https://platform.claude.com/customers/user-profiles and reads the status there. The app's **Overview** tab also lists the firm under **Linked customers**.